Replaying a Claude message thread (beta, header `message-threads-2026-08-12`) means sending your own full copy of the conversation to the Messages API as a new create request. That copy may hold prompt caching breakpoints that you added to message blocks on past turns. Before sending, delete the ones on earlier messages and leave a single one on the final block. Within a running thread no such edit is possible, since a sent `cache_control` breakpoint stays where it was put.